**Finding out which models your Claude Code account has**

A remembered list of model names can go stale, because names, versions, and availability shift over time. To learn which model Claude Code is running right now, which others your account may use, or to move from one to another, ask Claude Code directly. The command works whenever you need it, and its answer is the authoritative one for your account:

```
/model
```